**How long do session transcripts stick around?**

*I ran a pile of test sessions on Claude Managed Agents last week. Do the transcripts clean themselves up, or is that on me?*

That's on you. Sessions in Claude Managed Agents are stateful resources, and their transcripts persist until you delete them. Finishing a task doesn't remove the transcript, so last week's test sessions stay stored until you delete them.

A related point is zero data retention, usually shortened to ZDR. Claude Managed Agents is not eligible for ZDR, with one exception: self-hosted Managed Agents under Legacy ZDR. Outside that case, treat the feature as not covered. Claude Managed Agents is in beta, with the header `managed-agents-2026-04-01`.